Delivering a Claude Managed Agents session's events to the chat UI is one exercise of the Deal Desk workshop. Participants don't write the helpers: SSE (server-sent events) encoding, dedup and error bridging come in `lib/sse.ts`, the event-to-chat-message reducer is in `lib/chat.ts`, and both the per-thread event streams and the `threads.list` route for sub-agent threads are finished. What remains is to join `sessions.events.list` with `sessions.events.stream` and output SSE, which happens in `app/api/stream/[id]/route.ts`.